Sales trainers at a retailer attach PowerPoint decks and spreadsheets to their chats, but Claude can't parse them, so they have been pasting the contents in by hand. Their laptops run an earlier version of Claude Desktop on third-party (3P), where `desktopHome` is unset and Unified Claude, the combined chats-and-tasks experience, is off.

Advanced file analysis fits this need: Claude runs code in a sandbox, an isolated local VM, against the files. In this state the administrator turns on `chatAdvancedFileAnalysisEnabled`, which is off by default. It allows code execution on attached files and, inside a project, on files in the project's folders. The key has no effect unless Chat is enabled, so `chatTabEnabled` must be `true`.

When Unified Claude is on, or `desktopHome` is set to `off`, Claude Desktop ignores `chatAdvancedFileAnalysisEnabled`.